Running a particular skill from a Claude plugin inside Claude Code takes a slash, the plugin's name, a colon and the skill's name: `/plugin-name:skill-name`. The same shape with a command's name, `/plugin-name:command`, runs a command in Cowork. You can also skip the typing pattern in Cowork and explain what you need, and Claude brings in the skill that fits. If the plugin includes agents, Cowork runs them too.